"What order do I do this in?" asked a developer at a climbing-gym membership service, who wanted the company's Google Cloud project tied to its organization in Anthropic's Verification Portal and was about to start changing permissions.

Linking a cloud account takes three stages in a fixed order. She first identifies the account: on the **Linked accounts** page, she clicks **Link account** and enters it. Next she grants verification access by running the setup that the portal shows, then clicks **I’ve granted access**. Last, she clicks **Verify** so that the access is checked.

The account isn't linked until verification succeeds. Before then, the attempt is saved only in her browser, so other admins see the account as not linked. If “Couldn’t verify access” appears, she waits a minute and clicks **Try again**.